An IT administrator, Priyanka, gets the same ticket from three employees. They read that a self-created Claude account can be folded into the company workspace, but they find no such choice anywhere in their settings and suspect a bug.

The explanation lies in how their Claude Enterprise organization is configured. When an organization has turned on HIPAA readiness or customer-managed encryption keys (CMEK), its members don't see the voluntary migration choices, such as "Bring what you can" and "Start fresh." The "Close your personal account" entry in Settings > Account is missing for them too. Priyanka's organization uses CMEK, so the absence is expected.

She replies that each person's personal Claude account stays as it is. Enterprise organizations with either setting turned on can't receive data from a personal account. Employees can export their data for a copy, which excludes original uploaded files.